Board members of a housing cooperative want a short slide presentation before each meeting. The Go developer currently gets an outline from Claude and pastes it into slides by hand.

Anthropic provides an Agent Skill with the id `pptx` for creating presentations. In the Anthropic Go SDK, declare it as an `anthropic.SkillParams` entry with `Type` set to `anthropic.SkillParamsTypeAnthropic`, a `SkillID` and a `Version`, then pass the slice through the `OfContainers` variant of `Container`. This is non-beta, and the request needs a code execution tool.

```go
skills := []anthropic.SkillParams{
    {Type: anthropic.SkillParamsTypeAnthropic, SkillID: "pptx", Version: anthropic.String("latest")},
}

response, err := client.Messages.New(ctx, anthropic.MessageNewParams{
    Model:     "claude-opus-5-6",
    MaxTokens: 16000,
    Container: anthropic.MessageCreateParamsContainerUnion{
        OfContainers: &anthropic.ContainerParams{Skills: skills},
    },
    Tools: []anthropic.ToolUnionParam{
        {OfCodeExecutionTool20260521: &anthropic.CodeExecutionTool20260521Param{}},
    },
    Messages: []anthropic.MessageParam{
        anthropic.NewUserMessage(anthropic.NewTextBlock("Create a 3-slide presentation on the roof repair options")),
    },
})
```

The deck's `FileID` appears in the code execution result blocks.